# Troubleshooting: I Can't Find Dispatch or Its Export Buttons

**Symptom: Dispatch is missing from Claude Desktop and the web.**
This is expected. Dispatch, the Claude Cowork limited beta, is retired. Once it turns off, it vanishes from both places, stops sending notifications, and accepts neither messages nor new phone pairings. If you have chat history, Claude Mobile shows a read-only Dispatch tab. Past chats are readable there only for now, so save the ones you need.

**Symptom: I don't see where to export.**
Confirm that Claude Desktop is open on the computer you used with Dispatch and that you are signed in to the same Claude account. The "Dispatch is going away" card, with "Copy to project" and "Download files," is under Settings > Desktop app and stays for at least 30 days after your notice appears.

**Symptom: the options have been removed.**
Claude Desktop can no longer copy or download the data, but the files are still on your computer. Open the `local-agent-mode-sessions` folder:

- macOS: inside `~/Library/Application Support/Claude`
- Linux: inside `~/.config/Claude`
- Windows: search for `local-agent-mode-sessions`

From there, open the folder named with your account ID, then the folder named with your organization ID, then `agent`. Memory notes are in `memory`. Chat logs are raw files in folders whose names begin with `local_ditto_`. Copy the files to another location; don't move or delete them.

**Symptom: my scheduled tasks aren't in the `agent` folder.**
The list of scheduled tasks usually isn't stored there.